**What the number in `limit` promises**

Every list endpoint of the Claude Admin API, which manages an Anthropic organization under `https://api.anthropic.com/v1/organizations/*`, delivers its results in pages. A page is the batch of items in one HTTP response. A request for members with a limit of 10 can be written in several tools, and the 10 means different things in them.

Raw HTTP is the base case. With curl, `GET /v1/organizations/users?limit=10` brings back one page, and nothing fetches the next one automatically. The caller sends another request for each further page, following the cursor pagination in the Admin API reference.

The Python SDK builds a loop on top of that:

```python
for user in client.beta.organization.users.list(limit=10):
    print(user.email)
```

Here 10 is the page size. The iterator requests new pages as the loop consumes them, so an organization with 57 members prints 57 addresses.

The `ant` CLI reads the number as a ceiling. `ant beta:organization:users list --limit 10` prints ten members at most. The same capping applies to the lists of invites, workspaces, workspace members and API keys. These five are exceptions within `ant`, where most list commands treat `--limit` as the page size and use `--max-items` as the cap.

Spelling differs by language too. PHP and Ruby both take the value as a named argument written `limit: 10`:

```php
$client->beta->organization->users->list(limit: 10)
```

```ruby
client.beta.organization.users.list(limit: 10)
```

The SDK forms sit under the `beta` accessor and exist in releases from August 26, 2026 on.